A workshop leader is preparing a hands-on class in which thirty attendees build a haiku bot, each in a personal AWS account. The exercises need models that everyone in the room is eligible for, whatever their account.

Amazon Bedrock sets access criteria model by model, and six Claude models on the `bedrock-mantle` endpoint of Claude in Amazon Bedrock are marked Open, meaning open to all Amazon Bedrock customers:

| Model | Model ID |
| --- | --- |
| Claude Haiku 4.5 | `anthropic.claude-haiku-4-5` |
| Claude Sonnet 5 | `anthropic.claude-sonnet-5` |
| Claude Opus 4.7 | `anthropic.claude-opus-4-7` |
| Claude Opus 4.8 | `anthropic.claude-opus-4-8` |
| Claude Fable 5 | `anthropic.claude-fable-5` |
| Claude Fable 5.1 | `anthropic.claude-fable-5-1` |

Any of these IDs suits the handout. Attendees still need Amazon Bedrock model access enabled in their accounts for the chosen model, so that step belongs in the pre-class instructions.